**Q: Our research desk lives in Google's apps rather than Office. Is there a way to use Claude there, and how do I open it?**

There is: Anthropic offers Claude for Google Workspace, which works in Google Docs, Sheets, and Slides. You open it from the sidebar, so you keep working in the document, spreadsheet, or presentation you already have open. For finance users, Anthropic says it lets you pull in market data, filings, and internal research straight from your sources. An analyst drafting in Docs or building in Sheets can bring that material into the file through Claude in the sidebar.